**Claude Desktop policy in SSH remote sessions**

An SSH remote session in Claude Desktop runs Claude Code on the remote host rather than on the user's device. The host's operating system, installed packages, and settings therefore influence how the organization's policy takes effect. Most of the policy that Claude Desktop applies to a local Code session carries over to the host. There is one precedence rule to remember: when the host has Claude Code managed settings of its own, they win over the Claude Desktop policy, exactly as managed settings do for local sessions.